# Handover note: the support-triage agent is being retired

You are inheriting a Claude Managed Agents agent that runs on `claude-opus-5-6` and is due to be taken out of service. Managed Agents is in beta (header `managed-agents-2026-04-01`), and some agent behavior differs on Amazon Bedrock. An agent is the reusable configuration that sessions reference by ID, and three lifecycle operations act on it:

- **Update** produces another version when the configuration changes.
- **List versions** gives back the complete history.
- **Archive** freezes the agent as read-only.

Start with the history to see how the agent changed over time. The listing is paginated, and the Python SDK loop below walks through every page. Here `client` is the SDK client and `agent` is the triage agent.

```python
for version in client.beta.agents.versions.list(agent.id):
    print(version.version, version.updated_at.isoformat())
```

Before the final step, make sure that everyone understands what archiving does. There is no way to undo it. Anything that starts new sessions from this agent will no longer be able to, so move that code to a different agent first. Sessions that are already under way are not interrupted and continue to run. The API also rejects updates to an archived agent, so it cannot be edited afterward.

When the team agrees, run:

```python
archived = client.beta.agents.archive(agent.id)
print(f"Archived at: {archived.archived_at.isoformat()}")
```

The `archived_at` value in the response is the archive timestamp. Colleagues reading the result from C# or Go will find it as `ArchivedAt`, and those using Java or PHP as `archivedAt`.